**Q: I'm just getting started with Terraform and Anthropic. Is there a way to pull in a list of the vaults we already have, and what do I need to configure?**

Use the `anthropic_beta_vaults` data source in the Anthropic Terraform provider (`anthropics/anthropic`). A data source reads existing objects, and this one lists vaults and returns them in `items`, a read-only list of vault objects. Nothing is required: its three arguments, `betas`, `include_archived` and `max_items`, are all optional, so an empty block works.

```hcl
data "anthropic_beta_vaults" "all" {}

output "vaults" {
  value = data.anthropic_beta_vaults.all.items
}
```

The provider is in public beta, and Anthropic notes that breaking changes may require updates to your configuration as development continues.